Three vendors supply Claude-based tools to a commercial printing company: a quoting assistant, a proofreading tool and a support inbox. The developer drafting the budget memo writes that one approval from Anthropic will deliver the same result in every tool.

Approval of an application from a vendor's link covers the company's internal-use requests through that vendor, and each of its two benefits has a condition on the vendor's side:

- **Enterprise Frontier Safeguards (EFS, in beta):** requests get it only if the vendor supports EFS.
- **Data retention exemption:** Covered Models, the models that require data retention, run under the vendor's Legacy zero data retention (Legacy ZDR). The vendor must have Legacy ZDR and must have completed its own steps with Anthropic.

The exemption doesn't extend to Cyber Verification Program requests. The memo therefore needs each vendor's answer on EFS support, Legacy ZDR and those steps.